Halfway through connecting Sentry so Claude can fetch errors for her nonprofit's web team, Amara sees a pre-ticked box offering to add an extra component. Her habit with setup forms is to untick anything she didn't ask for.

This one should stay ticked. In the connect form for Claude Tag's Sentry connector, the box includes the Sentry plugin from Anthropic's plugin marketplace, and the plugin is how Claude knows how to call Sentry's API. If the form offers it, leave the box selected before clicking **Connect**.

When the form shows no such offer, Amara adds the plugin separately. It goes on Claude Tag's **Skills and plugins** tab, at https://claude.ai/admin-settings/claude-tag?access=plugins. By either route, she ends up with the connector and the plugin paired, so Claude can pull errors and stack traces into threads.